A vendor sells a warehouse-slotting agent to customers who reach Claude in different ways. The developer wants a shortlist of models that can rethink a plan after each shelf scan on every platform the customers use: the Claude API, Amazon Bedrock, Amazon Bedrock (bedrock-runtime), Claude Platform on AWS and Claude Models on Google Cloud (Anthropic managed).

The capability is interleaved thinking, where Claude reasons between tool calls as part of adaptive thinking. Nine models have it with available status, not beta, in the Messages API on all five platforms:

- Claude Fable 5.1 and Claude Fable 5
- Claude Opus 5.5, Claude Opus 5, Claude Opus 4.8 and Claude Opus 4.7
- Claude Sonnet 5.5 and Claude Sonnet 5
- Claude Haiku 5.5

With any of these, interleaved thinking is on by default in the Messages API.